Wedding planners using a seating-chart app can try a different model for a single conversation. The developer built this on Claude Managed Agents: the agent (the saved configuration) has the `model` below, and a session (one stateful interaction with that agent) overrides `model` when it is created.

```json
{"id": "claude-opus-5-6", "effort": "high"}
```

The override names only the other model, on the assumption that the rest is inherited:

```json
{"id": "claude-opus-5-5"}
```

Nothing is merged. A per-session `model` override replaces the agent's `model` object in full, so the agent's `"effort": "high"` does not reach that session. With no `effort` in the override, the session runs at the default effort level of `claude-opus-5-5`. To keep a chosen level, the developer repeats `effort` inside the override object. A level that the model doesn't support returns a 400 error.